Bringing every financial advisor up to the productivity of a firm's best is a goal one AI assistant pursues by taking over administrative tasks. Preparing the advisor, writing detailed notes, updating the firm's systems, and drafting the follow-up are the jobs it performs. The vendor's claim is that admin work goes away firm-wide rather than only for early adopters. The assistant making this claim is Zocks, listed on the Claude Marketplace.